**I'm new to async Python and use `with_raw_response` on the async client of Anthropic's Python SDK. What do I have to do differently when parsing the result in version 1.0?**

You need to await the parse step. In Python SDK 1.0, results obtained through `with_raw_response` on the async client require `await` in front of the `parse()` call:

```python
await response.parse()
```

Here `response` is the result that the `with_raw_response` call gave you. Anthropic states this requirement for the async client specifically, so look through your async code for any `response.parse()` that lacks `await`. The migration guide for 1.0 has a before-and-after snippet covering this change.